**Recovering when an MCP server rejects a cursor it once accepted**

Partway through a paginated list, a Model Context Protocol (MCP) client may get an error for a cursor that worked earlier. In that situation the client SHOULD throw away every page of the list that it has cached, not only the one that failed, and fetch the list again from the start. This handling of an invalid cursor, for results paginated with `nextCursor`, is specified in SEP-2549, "TTL for List Results" (created 2026-04-09, status Final), which is kept as a historical record of the accepted design.